**How cloud platforms shape user profile setup for Claude**

A user profile is the record that lets a request to Claude be attributed to one of your end customers, and each request identifies the profile by its ID. When Claude is reached through a cloud platform, three parts of the setup vary with the platform: the organization that holds the profiles, the accounts or projects that must be linked to that organization first, and the place in the request where the ID travels.

Amazon Bedrock, Claude Models on Google Cloud (Google managed), and Microsoft Foundry share one arrangement. For these three, you create profiles in an Anthropic organization that lives on a different platform, usually the Claude API. Two sets of credentials are therefore in play. The Anthropic organization's credentials manage the profiles and do nothing else, while calls to Claude continue to authenticate with the cloud platform's own credentials.

A company that also serves end customers directly on the Claude API should keep all of its profiles in the organization that serves those customers there. It should not open a fresh organization for each cloud, and it should not use a separate organization that it keeps for its own usage. The result is one profile and one ID per end customer, valid across the Claude API and the three cloud platforms.

User profiles have an access type, either `application` or `passthrough`. Both types work on Amazon Bedrock and on Claude Models on Google Cloud (Google managed).